**Monthly re-forecast: do I start from scratch with Claude every time?**

We re-forecast after each close. I assumed I'd have to set up the files for Claude as a one-off job each month.

You don't have to treat it as a one-off. If the forecast recurs monthly, create a project from your working folder, meaning the folder on your machine that holds the driver model and related files and that you gave Claude access to in the Claude desktop app. A project built from that folder keeps three things attached to it: the model, memory and scheduled runs. So when the next close arrives, the driver model, Claude's memory and any scheduled re-forecast are still tied to the same project.